Every night an agent clicks through a dental lab's old desktop ordering software and enters the day's jobs. It worked on Claude Fable 5.1. With the model changed to Claude Fable 5.2 on the Claude API, the request is rejected.

The cause is the tool definition. The agent declares `computer_20251124`, the earlier computer use tool, which Claude Fable 5.1 accepts with the `computer-use-2025-11-24` beta header. On Claude Fable 5.2 and Claude Mythos 5.2, declaring it returns a 400 `invalid_request_error` on every platform except Amazon Bedrock.

The fix is to move to the `computer_toolset_20260801` toolset, which is how both newer models support computer use. Claude Fable 5.1 accepts the toolset too, so the migration can happen before the model change. On Amazon Bedrock, both newer models still accept the earlier tool: with the InvokeModel API, send `computer-use-2025-11-24` in the request body's `anthropic_beta` array.